**No internet in the sandbox: what exit routes remain?**

*Our agents' commands need no network, so we chose `egress.mode: closed` for self-hosted Claude Managed Agents on Kubernetes. How could anything still get out?*

That mode blocks internet access, but sandboxes still reach your servers and the dispatcher, and data can still leave. As one example, code that brings its own key or token for your server can store data there.

Do three things before agents do real work:

1. Check that pings are blocked, since some network plugins let them bypass network policies.
2. Keep sandboxes off cluster DNS by excluding pods labeled `anthropic.com/role: sandbox` from any policy that gives all pods cluster DNS.
3. Review the mode's other limits in the documentation in your release archive.